An advisor weaker than the agent it guides is caught early in Claude Managed Agents (beta): the 400 comes when the agent is saved. An advisor model below the minimum capability bar is rejected the same way, while an advisor equal in capability to the agent is allowed. Developers who know which executor and advisor models the Messages API advisor tool permits together can reuse that knowledge, since the agent-advisor pairing check mirrors that table.